**Reading mass, volume and parameters from a Fusion model**

To get mass, volume or a bounding box through the Fusion connector, a script reads the body's `physicalProperties`; to run the parametric check, it reads `userParameters` along with what drives each feature. Scripts are needed because no read command exists for physical properties, parameters or regeneration health. The Claude for Manufacturing plugin's CAD adapter reference has these scripts, and all other inspection calls such as listing bodies or reading a toolpath, carry one setting that the server enforces:

```
readOnly: true
```